When a Claude API call goes wrong and you want to report it to Anthropic, the value to log is the request ID, a string such as `req_018EeWyXxfu5pfWkrYcMdjWG`. It arrives in the `request-id` response header. Python code using the Anthropic SDK does not need to read that header by hand, because each response object already carries the value as `_request_id`.

```python
message = client.messages.create(...)
print(message._request_id)
```